**Custom URI scheme entries for allowed link URIs**

A custom URI scheme, written like `myapp:`, is an entry form in the allowed link URIs list of a Claude Connectors Directory submission. That list declares the link targets a connector will request through the `ui/open-link` capability. The scheme form is for deep links into a native app that the submitter owns, and only the scheme is matched. Claude Desktop doesn't open these links.